Collecting last week's meeting notes, finding the action items in follow-up email threads and searching related documents can all be handed to Claude in the Claude apps. The reply includes inline citations, which let the person check each point against its origin and, Anthropic says, trust that Claude is working from the most recent context. These requests rely on the Google Workspace integration that Anthropic announced on April 15, 2025.